While drafting staff rules for Claude, the development director of a refugee services nonprofit reaches a hard question: how should the rules treat details about the people who give money and the people the organization serves? Anthropic addresses this in the on-demand webinar "Claude for Nonprofits: An Admin's Guide to Data Handling and AI Policy". One part of the session covers how to think about donor, client and health information. It also covers where HIPAA-readiness applies, and that is on Enterprise only, so it does not extend to Team. The webinar is intended for the admin in charge of a nonprofit's Claude settings, and it states at each step whether the step applies to Team, Enterprise or both. Its policy template separates encouraged uses, off-limits uses and uses that need asking first.